**I never wrote is_error, yet the API complains about it**

*Grepped my whole codebase: no `is_error` anywhere. I only add `status` to tool results for async tools. Still getting `` `status` and `is_error` cannot be sent together `` from the Claude Messages API.*

Look at how the block gets built. An SDK helper may be setting `is_error` on the `tool_result` for you, and even `is_error: false` counts as sending the field. The API rejects any block that has both fields with that 400 error.

When you need `status`, skip the helper and construct the block by hand:

```json
{
  "type": "tool_result",
  "tool_use_id": "<id of the tool_use block>",
  "status": "running",
  "content": "Indexing has begun."
}
```

For a result that failed, set `status` to `"failed"` rather than adding `is_error` back.